Splunk and Amazon CloudWatch Omni are partner platforms for Claude OpenTelemetry tracing whose descriptions overlap on two verbs, observe and evaluate. Splunk adds securing agents. Amazon CloudWatch Omni adds building and optimizing them. Both accept the OpenTelemetry Protocol (OTLP), so traces from the Claude API and the Anthropic SDK, which record each request and its steps, can be sent to either platform.